# How to reduce what the Microsoft 365 connector can read

In Claude for Government, clearing a default read permission under **Access** on the **Microsoft 365** card does not stop Claude Desktop from reading that content, because Microsoft Entra grants every permission approved for the application. Two procedures do reduce access.

## For one group

1. Register a second application in Entra and approve only the permissions that the group should have.
2. Open the group's card on the Config page, enter the new **Client ID**, select only those approved permissions under **Access**, and save.
3. Look up the group's members to confirm that they receive this card. Include anyone who belongs to another group, since a higher-priority group's settings would apply instead.
4. Ask the members to restart Claude Desktop and select **Connect** again.

Members find **Microsoft 365** under **Plugins > Connectors** (**Customize > Connectors** on earlier versions) and sign in with their Microsoft work account. The operating system's account picker opens on devices that meet the brokered sign-in requirements, and the default browser opens on the rest.

## For everyone using the application

Revoke every permission that reads the content, including a `ReadWrite` one such as `Mail.ReadWrite`.

1. Clear the permission under **Access** on every card that uses the application.
2. In the Entra admin center, remove it from the app registration's **API permissions**.
3. Revoke it under **Enterprise applications** > the application > **Permissions**. Permissions on the **User consent** tab, which members approved themselves, follow Microsoft's steps for managing application permissions.

Claude can continue using the permission until the member's current access token expires, up to about 28 hours later. Revoking the member's sessions can stop it sooner.